To have stored Claude prompts and responses kept in a cloud account that the organization itself owns, the feature to use is Enterprise Frontier Safeguards, abbreviated EFS. Anthropic offers it as a beta. An organization gets it under whatever agreement it holds with Anthropic, such as the Service Specific Terms, the Commercial Terms of Service, or the Internal use only terms.